Deciding in advance what Claude "says" makes a Rust test predictable, and Anthropic's beta Rust SDK for the Claude API provides a mock for that. Run `cargo add --dev anthropic --features test-util` to get it. In the test, line up a reply with `api.push_message(Message::mock("Hi"))` and give `api.client()` to the function under test. The `api` value itself comes from `let api = anthropic::transport::mock::MockHttpClient::new()`.